For an external link in an MCP app widget to skip the confirm modal, its origin (such as `https://api.example.com`) has to be listed in the connector's *Allowed link URIs*, and every origin is declared there. The link itself is opened with `app.openLink`. Both steps are required for the Claude connector directory under the external links item of `directory-checklist.md`, which belongs to the `build-mcp-app` skill of the `mcp-server-dev` plugin.